# What the Claude API is and what you need to start

The Claude API is a RESTful API served at `https://api.anthropic.com`. Through it, your own code can use two things: Claude models and Claude Managed Agents. A program might send messages to Claude, or it might run agent sessions in managed cloud sandboxes.

There are two prerequisites. You need a Claude Console account, and you need a way to authenticate your requests. If you want to see the API at work before writing code, the playground in the Claude Console lets you try it from a browser at `platform.claude.com/playground`.

For conversational interactions, the relevant endpoint is the Messages API, which sends messages to Claude with `POST /v1/messages`. To find out which Claude models are available and read their details, call the Models API with `GET /v1/models`.

The first-party Claude API is one of two routes to Claude, since Claude is also offered through cloud platforms. Four considerations guide the choice between them: your infrastructure, feature availability, your compliance requirements and your pricing preferences. The choice affects authentication as well, because code that reaches Claude through a cloud platform uses that platform's own credentials.